**So I've been clicking options and leaving comments all over my html-plan page. Those get sent to Claude automatically as I go, don't they?**

No, there is a paste step. On a page produced by the html-plan community plugin, you can give feedback in three ways: pick options, edit a schema, or comment on any claim or line. When you are finished, you press **Respond**, and you paste the one resulting answer back to Claude yourself.

Your option choices, schema edits and comments go back together as that single answer. The full sequence is to mark up the HTML page, press **Respond**, and then paste the answer into your conversation with Claude.